**Q: Planning a nightly cleanup: delete every plugin in our Claude Enterprise inventory that isn't in our build manifest. Safe, given that only our pipeline publishes plugins?**

That assumption does not hold. Your pipeline is only one way plugins arrive, because members and administrators can also add them in claude.ai. The Plugins API inventory from `GET /v1/organizations/plugins` might therefore list plugins that none of your pipelines created.

A job that calls `DELETE /v1/organizations/plugins/{plugin_id}` on every unrecognized entry could remove plugins that colleagues added by hand. Have the script report the unknown plugins for a person to review, or limit deletion to plugin IDs that your pipeline recorded when it uploaded them.